**Telling apart what an agent's messages contain**

While looping over the output of `query()` in the Claude Agent SDK for TypeScript, a program meets different kinds of content. Claude's own responses, with the actual message content, arrive under the type `assistant`. Tool execution results come as `result`. System-level messages and prompts are labeled `system`. The SDK's Hello World example presents these as the three types of messages that the SDK returns.